A cleanup script at an auction house lists the service logins that Claude uses in Slack and removes the obsolete ones. One obsolete entry, for an old valuation database, shows `read_only` set to `true`, and the developer wonders whether the script can handle it.

It can't. These logins are credentials on a Claude Tag Bundle, and the Claude Tag API, a beta for Claude Enterprise organizations only, can neither update nor delete a read-only credential, such as one of a type that the API can't add. An admin removes that entry in claude.ai. Every other credential is deleted by sending its ID, using an Enterprise Admin API key with the `write:claude_tag` scope. The script should check `read_only` on each listed credential, delete those where it isn't `true`, and report the rest for removal in claude.ai. Deletions are permanent.